**Reference card: how HubSpot CRM requests identify types and records**

A HubSpot CRM API request names an object type in its URL, and some calls name records in the body. This card follows the hubspot-api skill's endpoint reference in Anthropic's claude-tag-plugins repository.

**Types.** A name or its object type ID can fill `{type}` in the URL.

| Name | ID | Name | ID |
|---|---|---|---|
| contacts | `0-1` | feedback_submissions | `0-19` |
| companies | `0-2` | tasks | `0-27` |
| deals | `0-3` | notes | `0-46` |
| tickets | `0-5` | meetings | `0-47` |
| products | `0-7` | calls | `0-48` |
| line_items | `0-8` | emails | `0-49` |
| quotes | `0-14` | leads | `0-136` |
| communications | `0-18` | | |

**Records in a merge.** Combining two records uses `POST /crm/v3/objects/{type}/merge`, and its body holds two keys, `{"primaryObjectId","objectIdToMerge"}`. For companies, the path can read `/crm/v3/objects/0-2/merge`.

**Records in a batch.** Each batch body wraps its entries in `inputs`, and `?` marks an optional field:

```
batch/read     {inputs:[{id}], properties, propertiesWithHistory?, idProperty?}
batch/create   {inputs:[{properties, associations?}]}
batch/update   {inputs:[{id, properties, idProperty?}]}
batch/upsert   {inputs:[{idProperty, id, properties}]}
batch/archive  {inputs:[{id}]}
```

The position of `idProperty` varies. It sits beside `inputs` for `read`, is optional inside each input for `update`, and is shown without the optional mark inside each input for `upsert`. `POST /crm/v3/objects/{type}/batch/upsert` is a create-or-update call keyed on a unique property. Inputs to `create` carry no `id`, and inputs to `archive` carry nothing else.